Some actions, such as a release, should wait until a person has approved them, even when Claude is involved in every stage of the software development lifecycle (SDLC). For organizations that already use Claude Code, Claude Academy's "The AI-native SDLC playbook" describes a mechanism that pauses such an action pending human approval. That mechanism is the hook.